**How to build interactive training with the Articulate plugin for Claude**

The Articulate plugin, which is listed in the Claude marketplace, links Claude with Articulate so that interactive training can be built right from Claude. The steps below follow the order that the plugin's listing gives for new training, with an optional look at existing courses placed first.

1. **Add the plugin.** Use the "Add to Claude" link on the Articulate page of the marketplace.
2. **Look at what already exists, if you want to.** The plugin lets you search and browse your existing courses. The listing names "List trainings" as one of its two key use cases.
3. **Describe the training.** State the topic, the goals, who the training is for, and how in-depth it should be. For example, you might write: "I'm creating training on running effective meetings. The goal is for learners to plan an agenda and close with clear next steps. It's for new team leads, and it should be a short introduction."
4. **Open and review the outline.** The outline is created for you in Articulate, and you open it to check it. This stage corresponds to the other key use case, "Create a training outline".
5. **Generate the full content.** Once you have reviewed the outline, generate the complete content for your interactive training.

Steps 3 to 5 deal with new training, while step 2 deals with courses that you already have.